**Migration guidance from Opus 4.7 to Opus 4.8 in Claude Code**

Developers moving from Claude Opus 4.7 to Claude Opus 4.8 got migration guidance inside Claude Code on May 28, 2026. Version 2.1.154 placed the 4.7 → 4.8 guidance in one of its skills, together with support for the newer Opus 4.8 model. The skill that received both additions was `/claude-api`.